Waiting makes sense for a run that is clearly active and close to finishing, but not for one that is paused, could take hours, or is in a state nobody can determine. The question arises when someone wants to read an agent's plan before making an edit and the job is still going. In Claude Managed Agents (beta), that plan is the dynamic workflow, and the agent can be asked for it only once the workflow run has ended. If waiting is ruled out, the edit proceeds without it and is flagged as inferred from events and threads.